**Q: A colleague told me Kai reaches Claude through Amazon Bedrock, and that security drove the choice. Is that accurate?**

That's accurate. The cybersecurity company Kai builds for Fortune 500 and Global 2000 enterprises. The vulnerability data, asset metadata, and environment context those customers put into the platform carry hard requirements about where it goes and who can access it. Co-founder and CTO Damiano Bolzoni said that for a platform handling sensitive data at Kai's scale, the access path to the model is not an implementation detail but "a security decision in its own right." Kai chose Amazon Bedrock. In Bolzoni's words, "Bedrock gave us the access controls, monitoring, and compliance framework that made autonomous execution at enterprise scale something our customers could approve, not just evaluate."